A neighborhood theater connects a program-notes generator so that the Claude usage lands on its own bill. The manager had never used the API before, finished every screen, and yet each request fails.

The generator uses Linked billing, a beta feature of Claude Platform OAuth in which the customer's Claude organization pays. Because the manager's account belonged to no Claude Platform organization, the approval page offered **Set up Claude Platform**. That option opens the Claude Console to create an organization and afterward returns to the approval. Creating the organization is a separate step from setting up billing, and until billing is set up, requests billed to it get `user_profile_not_billable`. The developer can catch that error and tell the manager to set up billing for the new organization.